**AWS Marketplace plugin: tool list**

The AWS Marketplace plugin for Claude lists 11 tools on its Claude marketplace page, in this order:

- `ask_aws_marketplace`
- `generate_aws_marketplace_file_upload_url`
- `get_aws_marketplace_uploaded_files`
- `delete_aws_marketplace_uploaded_file`
- `get_aws_marketplace_recommendations_report`
- `get_aws_marketplace_comparisons_report`
- `get_aws_marketplace_evaluation_report`
- `delete_aws_marketplace_conversation`
- `get_aws_marketplace_solution`
- `get_aws_marketplace_related_solutions`
- `search_aws_marketplace_solutions`

Each name includes the string `aws_marketplace`. The listing presents the plugin as a way to discover, evaluate and procure cloud solutions from Claude.